Tightening an environment in Claude Managed Agents (beta), for instance by switching its networking to `limited` or trimming its host list, is not guaranteed to affect sessions already in progress. A running session can keep the earlier limits until it ends. Follow the change with two steps: start new sessions, and stop the sessions that were running before you made it.